Marta's price-monitoring agent quits halfway through a run whenever her hosted browser is slow to list its tabs. She built it on the browser toolset (`browser_toolset_20260801`), a beta helper in the Anthropic TypeScript SDK, and the culprit is her state report.

That report is `browserState(ctx)`, the function through which a driver describes the browser to the SDK. It is a required constructor option of `BetaAbstractBrowserToolset20260801`, so she passes it to `super(...)` and does not override it as a method:

```ts
super({ ...options, browserState: () => ({ tabs: tabs(), state_changes: backend.drainChanges() }) });
```

Here `tabs()` and `backend` are her own code. The SDK calls `browserState` after every call, including calls that failed or were refused. Any exception that escapes it stops the whole run, so Marta wraps the backend lookups in `try`/`catch` inside the function and handles failures there.